Heating technicians ask a repair assistant one question, climb onto the roof, and return 20 to 45 minutes later with the next. The app runs on Claude Opus 5.5 and pings the Claude API throughout each absence so that the service manual stays in the 5-minute prompt cache.

Those pings are keep-alive requests (`max_tokens: 1`), and they lose money in this pattern. In Anthropic's measurements, when every turn followed a pause of 6 minutes or more, keep-alive requests cost more than the 1-hour cache duration on Claude Sonnet 5, Claude Opus 5, and Claude Opus 5.5. On Claude Opus 5.5 the penalty grew with the pause: 4% to 6% more at 6 minutes, 9% to 10% at 20 minutes, and 56% to 58% at 45 minutes. The developer should remove the pinger and cache the manual with the 1-hour duration.